**Q: What's the minimum `ant` version I should put in our onboarding guide for people using Claude Models on Google Cloud (Anthropic managed)? I've seen both 1.39.0 and 1.43.0 mentioned.**

Write "the latest `ant`, 1.43.0 or later". The two numbers mean different things. 1.43.0 is the floor you should install for this platform. 1.39.0 marks a hazard: releases of the `ant` CLI before it ignore the Google Cloud settings and may send requests to the Claude API instead of through your Google Cloud project.

Add a note for anyone running `ant apply`, because that command has its own version requirement that should be checked separately. After installing, `ant auth status` should show `Google Cloud` as the active credential.